Someone partway through modernizing a legacy codebase with Claude Code may lose track of what has been done and what comes next. For that moment, the Code Modernization plugin in Anthropic's claude-plugins-official repository offers a one-screen report: how far the work has progressed, what has gone stale, and precisely which command to run next. The command that produces it is `modernize-status`, whose argument hint is `<system>`, and it is described as the place to start when unsure.